After each merge, the CI job at a property-management company runs a script that sets up the tenant-support agent on Claude. The script only knows how to create things, so the account now holds a dozen near-identical agents and memory stores.

The `ant` CLI has a command for this. Version 1.30.0, released on September 3, 2026, added `ant apply`, which creates and updates agents, environments, skills, memory stores, and deployments from files in a repository. The developer describes each resource in a file, then runs the command and approves the plan it prints:

```bash
ant apply
```

The command writes a lockfile named `claude-lock.json`, and that file should be committed. With it in the repository, later runs update the same resources instead of creating new ones, whether they happen on a laptop or in CI.